The introductory lesson of AI Fluency for pK-12 Train the Trainer on Claude Academy is short, with an estimated time of about 5 minutes. It sets the learner up to facilitate and has three goals: seeing how the kit connects to AI Fluency for pK-12 Educators, understanding why educator voice belongs at the center of AI decisions, and knowing what the kit contains and how to use it to run a session.